**Claude Client SDK compared with the Claude Agent SDK**

The Claude Client SDK gives your code direct access to the Claude API, from any of the client SDK languages. The tool loop is handled in one of two ways: you write it yourself, or you let the client SDK's tool runner drive it. The tool runner is in beta. Pick the Client SDK over the Claude Agent SDK when calling the Claude API directly from your own code is what you want.